**A second install reuses what claude.ai already has**

Deploying an existing Claude Enterprise MCP tunnel again doesn't call for re-adding servers in claude.ai that are already connected there. The count follows servers, one entry apiece. A server without an entry gets one at an address built from its route name, then the tunnel domain from the tunnel's page, then its path, for example `https://docs.abc123.tunnel.anthropic.com/mcp`. Each such entry is a custom connector.